At a mobile game studio, every server change passes through a reviewed pull request. Claude's behavior in the studio's Slack is the exception: someone edits it by hand, and teammates find out when Claude starts answering differently in the live-ops channel.

Anthropic's Terraform provider closes that gap. Terraform is a tool that manages systems from configuration files, and the provider includes resources whose names begin with `anthropic_beta_claude_tag_`. These resources call the Claude Tag API on the studio's behalf, so nobody has to write the requests. Examples are `anthropic_beta_claude_tag_slack_channel` for one channel and `anthropic_beta_claude_tag_slack_workspace` for a workspace.

With the settings declared in files, a change to how Claude acts in Slack gets the same review as the studio's infrastructure. The Claude Tag API is in beta and is limited to Claude Enterprise organizations.